Render's official MCP server, through which AI apps and agents manage Render infrastructure in natural language, can stream logs and analyze performance metrics. Both activities are scoped to a workspace that the user chooses. Its Claude marketplace listing shows two tools for logs and one for metrics:

```
list_logs
list_log_label_values
get_metrics
```